The permission prompt in Claude for Android appears in context, when a feature such as location or calendar access needs it, and comes with a clear explanation of why the access is needed. It offers three options: Allow once, Always allow, or Don't allow. Claude requests a permission only if a specific feature requires it. A user can always decline and continue to use Claude's other capabilities.